Staging and production live in separate Claude Console workspaces at a ticket-resale startup. An admin sets out to remove the staging link between a seat-map agent and an internal MCP server, but has the production workspace open and is about to search for the link there.

The link is an MCP tunnel, a Claude Platform research preview feature for reaching MCP servers in a private network. Every tunnel is workspace-scoped: it belongs to whichever workspace was selected in the Console at the moment it was created. This one was created with staging selected, so staging is where it lives.

Before archiving, the admin chooses staging in the workspace picker in the sidebar of the MCP tunnels page. From there the tunnel's row menu offers **Archive**. Since archiving cannot be undone and cuts off new connections immediately, picking the right workspace also keeps production tunnels out of harm's way.